A paralegal at a small firm spends much of her week turning the firm's standard documents into finished drafts for clients. She already uses Claude for other work and wonders whether she can produce those drafts there without giving up the wording the partners have signed off on.

Smarter Drafter, a plugin listed in the Claude marketplace, is built for this. It lets a user draft client-ready legal documents from the firm's approved templates inside Claude. The listing page at claude.com/marketplace/plugins/smarter-drafter carries an "Add to Claude" button. The templates remain the firm's own. Claude gathers the information and selects the template, while Smarter Drafter generates the finished document, so the paralegal works in a conversation and receives a draft based on approved material.